Before signing with a new distributor, a coffee roastery's developer wants a throwaway Python script: hand Claude the contract, get an answer, and leave no stored file behind.

The Claude Platform Files API gives the script three stages. It creates a client and uploads the PDF, it references `uploaded.id` in Messages API requests, and it deletes the file at the end:

```python
import anthropic

client = anthropic.Anthropic()
uploaded = client.files.upload(
    file=("contract.pdf", open("contract.pdf", "rb"), "application/pdf"),
)

response = client.messages.create(
    model="claude-opus-5-6",
    max_tokens=16000,
    messages=[{"role": "user", "content": [
        {"type": "text", "text": "What is the termination clause?"},
        {"type": "document", "source": {"type": "file", "file_id": uploaded.id}},
    ]}],
)

client.files.delete(uploaded.id)
```

Without the last line the contract would stay stored, since files persist until deleted or until an optional expiry. The script needs SDK 0.124.0 or later and no beta header. Amazon Bedrock and Google Vertex AI don't offer the Files API.